An internal tools administrator is writing an inventory of what each add-on lets Claude do. He has already recorded the table, spreadsheet and reporting tools of one portfolio add-on and wants the exact names of the ones for resources and skills.

The add-on is Lumonic, a plugin in the Claude marketplace that connects Claude to permission-aware portfolio monitoring and reporting data. Its tool list includes two resource tools and two skill tools:

```
resources_list
resources_read
skills_list
skills_read
```

The two pairs follow the same naming pattern, with one name ending in `_list` and the other in `_read`. For resources he records `resources_list` and `resources_read`; for skills he records `skills_list` and `skills_read`. His inventory can also carry the condition from Lumonic's listing: Claude can only access the Lumonic workspaces and data available to the authenticated user.